On a building site, a foreman has two material substitutions awaiting sign-off from the procurement agent. He approves the first, an error flashes, and the agent acts as though he said nothing. The developer considers rebuilding the whole session.

That isn't needed in Claude Managed Agents (beta, header `managed-agents-2026-04-01`) with async tools. The thread was idle at `requires_action`, meaning a tool call from one of its scripts waits on the developer. As it started to run again, an `exhausted` error from outside a model request came: a `session.error` event whose `retry_status` has type `exhausted`. Because the second call still waits, the thread goes idle with `requires_action` once more and its scripts stay open. The foreman's approval, like any message or answer sent at that point, stays unread until the thread gets its next input. The app should prompt him for the second decision.